**The `tool_choice` parameter in Claude tool use**

Tool use lets a developer describe functions, called tools, that Claude can ask to call while it answers a request. Supplying tools leaves one question open: whether Claude is obliged to call one. The `tool_choice` parameter settles that question. In the Anthropic Python SDK it is an argument to `client.messages.create`, passed next to the `tools` list.

The Claude Cookbook's "Tool choice" notebook, published May 15, 2024, lays out three options, which differ in how much of the decision stays with Claude:

- `auto` leaves the whole decision to Claude. It may call any of the provided tools, or none of them.
- `any` removes the option of calling nothing. Claude has to use one of the provided tools, but no particular tool is imposed.
- `tool` removes both choices. Claude always uses the particular tool that the developer selects.

The option goes in the `type` key of a dictionary, as in this argument:

```python
tool_choice={"type": "auto"}
```

Because `auto` is the default behavior when working with tools, writing it out makes explicit what Claude would do anyway.

The other two options, `{"type": "tool"}` and `{"type": "any"}`, are known together as forced tool choice, and support for them depends on the model. Claude Haiku 5.5, whose model name is `claude-haiku-5-5`, accepts both. Claude Opus 5.5, Claude Sonnet 5.5 and Claude Fable 5.1 reject both with a 400 error, so a request that forces a tool call on Claude Haiku 5.5 cannot be moved unchanged to any of those three models.